Acting on someone's behalf, under that person's identity and with exactly that person's permissions, is how Claude operates inside a Supersei workspace. The access covers reading the workspace as well as running it. This arrangement is provided by the Supersei CRM connector in the Claude marketplace, whose listing presents Supersei as a sales CRM meant for teams whose work happens on WhatsApp and the phone.